**Q: My manager asked me to sum up Claude Opus 5.5 in a sentence: how good is it, and is it cheaper than what we run now? We're on Opus 5.**

Anthropic's own summary covers both points: Claude Opus 5.5 performs at the level of Claude Fable 5.1 on most work, and it costs about 40% less to run than Claude Opus 5 on typical workloads. Keep the qualifiers when you pass this on. The performance comparison is for "most work," not every task, and the saving is an approximate figure for typical workloads. Both are Anthropic's claims. The 40% figure also differs from the list-price change: input and output token prices for Opus 5.5 are 20% below those of Opus 5.